An engineering director is deciding whether to fund a rewrite of the system that picks which tests run on each pull request, and she wants evidence that a rewrite can stop a growing backlog. Sachin Malhotra's September 14, 2026 article on scaling test impact analysis at Anthropic offers one measurement. Test impact analysis, also called test selection, decides which tests run on each change. Anthropic tracked the hourly maximum of job-result events that were queued and unprocessed. Before the redesign, a backlog built up most days and grew week over week. After cutover and tuning, the measure was flat. In the redesign, stateless workers append results to a journal in an in-memory data store, and a separate process rolls the journal up into per-test history every few seconds. Malhotra notes that this architecture is more expensive to run than the old single process.